Slash commands never stick in the memory of one startup founder, who codes only a few evenings a week. He has just changed several files in Claude Code and suspects he may have pasted a token into one of them. He would rather ask in plain words than look up syntax.

The Aikido Security plugin for Claude Code allows that. Besides the `/aikido:scan` command, users can ask Claude in natural language. For his worry about the token, he can type:

```
check for exposed secrets in the files I changed
```

For a broader check, he can write:

```
scan my code for security vulnerabilities
```

Both phrasings are examples given in the plugin's marketplace listing. The plugin still needs to be installed and configured with an Aikido API key before he asks.